Getting a Claude feature on the same day it reaches the first-party Claude API is what same-day parity means, and the AWS offering that has it is Claude Platform on AWS. Anthropic operates that platform itself. Amazon Bedrock is a different case: it is a third-party platform, as are Microsoft Foundry and Google Cloud Vertex AI, and each of those three has its own list of supported Claude features that can fall short of the first-party API.